# AI ROI at DoorDash: Engineering Compared with Knowledge Work

Boris Cherny, creator of Claude Code at Anthropic, asked DoorDash co-founder and CTO Andy Fang in an Office Hours interview how he thinks about return on investment (ROI) from AI. Fang gave different answers for engineering and for knowledge work.

| | Engineering | Knowledge work |
|---|---|---|
| How clear ROI is, per Fang | More straightforward | Early, in an exploration phase |
| What DoorDash looks at | Code throughput, and above all faster customer value | Time saved on common tasks, and workflows automated per department |

**Engineering.** Fang conceded that code throughput is "not a perfect metric and it's a gameable metric," yet he considers it directionally correct in a lot of ways. Because the same project can be finished faster with fewer people, he wants the people DoorDash has today using AI as much as possible. Throughput is not the final test. Engineering work also depends on design and cross-functional support, and Fang named customers seeing the product live faster, rather than merged code alone, as the ultimate success metric.

**Knowledge work.** At the time of the interview, DoorDash was thinking about ROI here in two ways. One was raising the baseline, meaning the time saved for the average person on tasks that everybody needs to do. The other was identifying particular workflows to automate for a department or domain, which Fang thought might end up being more impactful.

He said the company was just scratching the surface of what Cowork, which all 4,000 DoorDash employees have, can do beyond triaging email. His example was sales teams, whose outreach to tens of thousands of merchants is a lot of manual work that AI could streamline and make more accurate, vetted and consistent.